**Referencing a GitLab project in a Claude Tag thread**

A GitLab project is referenced in a Claude Tag thread by its full project URL. The user gives Claude that URL, and Claude reads the project through the GitLab API using the GitLab connector. GitHub behaves differently in Claude Tag: typing `owner/repo` in the message auto-attaches the repository, a shorthand that belongs to the GitHub integration.